Knowing that your own certificates will work on a Claude Enterprise MCP tunnel takes more than the absence of an error message. A certificate authority (CA) can be uploaded successfully without that result proving it meets all of the requirements, which cover the file, type, validity, signature, key, and extensions. The additional step is a server certificate check, done on any server certificate issued from that CA.